A missing `actor_sub` claim calls for refusing the tool call whenever the receiver's rule depends on the caller. In self-hosted Claude Managed Agents with single sign-on, that claim of the agent token (the JWT sent with an agent's MCP calls) names the caller that created the session. An MCP server or gateway can't count on finding it. Examples of tokens that can come without it are a tool listing's token, the token of a subagent's call, and all tokens of a session created by the server API key.